Write-only arguments of `anthropic_beta_deployment`, a resource of the Anthropic Terraform provider, are never stored in Terraform state or shown in plan output. Setting one needs Terraform 1.11 or later. Terraform cannot see when a write-only value changes, so editing the value alone does not send it. To send a new value, also change the argument's `_wo_version` companion.